**Q: I had Enterprise Frontier Safeguards down as a finished, GA product. Which terms does it fall under?**

One correction first: Enterprise Frontier Safeguards (EFS) is in beta. As for terms, EFS is made available under the agreement your company has with Anthropic. Examples of the terms that make up that agreement are the Internal use only terms, the Commercial Terms of Service (https://www.anthropic.com/legal/commercial-terms), and the Service Specific Terms (https://www.anthropic.com/legal/service-specific-terms). Treat those three as examples, and check your company's own agreement with Anthropic for what applies to you. Only companies that Anthropic approves can turn EFS on.